**Timeline: Zoom Meeting SDK bot authentication rules through February 2026**

The Zoom plugin in Anthropic's knowledge-work-plugins repository is a Claude plugin for planning, building and debugging Zoom integrations. Its Meeting SDK bot authentication guide sets out three stages in the credentials a bot needs to join a meeting.

**Starting state (the row the guide labels "Now").** JWT signatures are required and ZAK tokens are optional. A JWT signature is generated on the server from the SDK Client ID and Client Secret and authenticates the application to the Meeting SDK. It is different from the deprecated JWT App Type, which was for REST API authentication. A ZAK (Zoom Access Key) token is a short-lived credential showing that the bot is authenticated as a specific Zoom user.

**November 2025.** The guide dates Meeting SDK v6.6.10 to this month. That release brought error codes specific to OBF (On-Behalf-Of) tokens, the credential that ties a bot to a particular user who is present in the meeting. From v6.6.10 onward, a bot that joins before its authorizing user is in the meeting receives this code:

```
MEETING_FAIL_AUTHORIZED_USER_NOT_INMEETING
```

**February 23, 2026.** Starting on this date, the guide says, a Meeting SDK app or bot joining an external meeting needs either an OBF token or a ZAK token. Before that date, either token was optional for external meetings.

| Date | Rule or release |
|---|---|
| Starting state | JWT signature required, ZAK optional |
| Nov 2025 | SDK v6.6.10 with OBF-specific error codes |
| Feb 23, 2026 | OBF or ZAK required for external meetings |

The February rule adds a token without replacing the JWT signature, which the guide says every Meeting SDK join requires.